**Rebuilding the request after a thread refuses to continue**

After a `thread_` error code, the short request that relied on the message thread can be replaced by one that carries everything itself. Earlier turns and complete blocks go in, `system` and `tools` return even though the continue request omitted them, and the token and beta headers stay as they were. You may send it in a new thread or with no `thread` field. A fresh thread gives no extra freedom, because the restriction on which fields can change applies there as well. This is resuming with the full conversation under Resumable Messages, a Claude API beta.